Having added a Claude Tag Bundle credential through the Claude Tag API doesn't guarantee that the API can always replace its secret. Say your code added an `oauth2_jwt_bearer` credential, and a teammate later edited it in claude.ai. Sending a new `private_key` may now return `400` with `credential_read_only`. A change in claude.ai can turn an API-added credential into a read-only one, shown by `read_only` being `true`, and the API then can't rotate the secret. The Claude Tag API is in beta for Claude Enterprise organizations only.